"No family history of X" says both that a condition is absent and that it concerns a relative, which a single flat enum has no way to express. Anthropic's clinical-note-extract skill, from the experimental Claude for Healthcare plugin, records it on two axes as `absent` and `family_member`. Under the same rules, "for DVT prophylaxis" is treated as an indication and marked `temporality: hypothetical`, negation yields `presence: absent`, unstated drug classes are left out, and several notes joined into one input are refused.